**Q: I'm new to Cowork. Claude drafted a project plan for me and I like nearly all of it, but one paragraph needs to be tighter. If I ask for a fix, I assume it only touches that paragraph and keeps the rest, right?**

Yes, provided you ask through in-place editing. In Claude chat or Cowork, the draft opens beside the conversation. Highlight the passage you want changed, then type the change you want, for example "tighten this to two sentences." Claude edits that spot and leaves the parts you liked alone. Anthropic's changelog puts the steps this way: "Mark the part you want changed, type the change, and Claude edits that spot." The same approach works for other drafts Claude writes, such as a report or a brief.